Setting up a second computer with your history from Claude for Government Web doesn't depend on the first one, because you can repeat the copy there, and repeating it on the original machine skips conversations already present. The limit is scope: later work done in Claude Desktop isn't included, only content that was in the web app. Moving Claude Desktop's own data takes a zip file export, which is separate from this repeatable web app import.